**Generated and hand-written tests in Anthropic's C# SDK: a comparison**

The anthropic-sdk-csharp repository, home of Anthropic's official C# SDK, contains two kinds of xunit tests, and its CLAUDE.md contributor guide sets different conventions for each.

*Base class.* Generated tests build on `TestBase`. Hand-written tests do not inherit it; they are plain xunit classes laid out as arrange, act, assert. `Xunit` is a global using, and async SDK calls take `TestContext.Current.CancellationToken`.

*Location.* Hand-written tests belong outside `Services/` and `Models/`. The only hand-written classes allowed in those folders are the `*MultiClientTest` wrappers, which subclass the generated service tests. The `detect-breaking-changes` check compiles the copies of those two folders from `main` instead of the branch's copies, so if a test there stops compiling, no edit on a branch can repair it.

*Attributes.* A generated `*ServiceTest` method falls into one of three groups:

- A method that has a `[Theory] + [AnthropicTestClients]` wrapper in a `*MultiClientTest` runs against every client flavour, and its own `[Fact]` is removed.
- A method without such a wrapper keeps `[Fact]` and runs once, against the default client.
- A method marked `[Fact(Skip = …)]` is left untouched, because the mock cannot serve its endpoint.

*Effect of regeneration.* Codegen, the step that produces much of the SDK from the OpenAPI spec, puts `[Fact]` back on the methods that it regenerates. `GeneratedTestConformanceTest` reports this only as a printed warning and does not fail. Contributors therefore have to strip the attribute again from wrapped services after each codegen update.